With a hearing approaching, a litigation team leader has piles of documents, several witnesses to prepare for and a brief still unwritten. Anthropic's guide "Claude for the legal industry" notes that litigation practices process huge volumes of unstructured material on tight timelines, and says Claude can shorten review cycles and improve consistency. For his document pile, the guide's illustrative list includes discovery document review and privilege coding. Deposition preparation and witness summaries address the witnesses, while brief drafting and citation checking address the brief. The list also names pleadings analysis and motion drafting, along with expert report review. As with other legal work that teams first bring to Claude, the guide describes human review before anything ships.